`agents.create()` is the required first step in Claude Managed Agents (beta), because every session references an agent that already exists. Call it once, from a setup script, and store `agent.id` and `agent.version`. Later changes go through `POST /v1/agents/{id}`. An update that changes the agent produces a new immutable version, and running sessions keep the version they were pinned to. For an agent managed with `ant apply`, edit its file and re-run instead, since an outside update makes the next `ant apply` refuse to run.